**My single-agent fact checker keeps missing small wording changes in quotes. I figure I just need a smarter model, right?**

Changing the structure may be the better fix. The Claude Cookbook fact-check example plants this kind of mismatch: a draft investor update says "the fastest-growing", while the cited article says "one of the fastest-growing online cycling retailers". A single rushed agent often glosses over that difference.

The example uses a Claude Code dynamic workflow, a script Claude writes to coordinate subagents, launched from the Python Agent SDK. Each claim gets a dedicated verifier with nothing else in its context, and confirmed verdicts are then challenged by a skeptic agent. A subtle mismatch is much harder to slip past that arrangement. The precision comes from the workflow's structure rather than from a smarter model, at the cost of more tokens.